**How does web fetch treat links with a password or API key embedded in them? We have a report URL like that, and I'd like to know the rule before building on it.**

The Claude API's web fetch tool refuses any URL that appears to contain a credential and returns the error code `url_not_allowed`. The exception is a credential that appears in the system prompt or in the text of a user message. Appearing only in a tool result is not enough.

To fetch your report, include the full URL in a user message.

Keep a second rule in mind if you were thinking of using the system prompt alone. A credential placed there satisfies the credential check, but a URL that appears only in the system prompt still can't be fetched. A user message containing the URL meets both rules.